**State the goal, then share the case**

People work through consulting cases for different reasons: some have interviews to prepare for, some want to develop their skills, and others want to learn proven frameworks. Whichever reason applies, it belongs in the opening message to Claude. Alongside that goal, the learner uploads the practice case study itself. Those two steps, sharing the case and naming the purpose, are how case interview practice with Claude gets under way.